When something breaks in the TRES Finance plugin for Claude Code, the team needs the observed result, the expected result, the steps to reproduce, the text of any error message and a concrete example like a wallet address, tx hash or the input entered. Wrong data from the TRES MCP calls for different details: the tool or query involved, the data returned and its flaw, the expected data, and the specific query or identifiers. Claude is directed to gather these two sets of details, for bug reports and for MCP/data issues respectively, by the feedback skill `tres-request-skill-update`.